"Stop Drawing Dead Fish" is a Bret Victor talk that Anthropic product designer Nate Parrott says every designer should watch at some point. In his July 24, 2026 article on Claude Design, he quotes its blurb: "Everything we draw should be alive by default." Parrott encourages designers, in Claude Design or any other tool, to think about how to make their creations alive. His favorite Claude Design creations don't fit existing boxes: docs with interactive simulations, slide decks that talk to you, diagrams that are also videos, and designs that are also their own editors.